**Finding one channel's exact identifier**

Mei wants only the `#finance-reports` channel's Claude to reach a Google Cloud bucket. A colleague pastes a long identifier into chat and says it's the right one, but she would rather confirm it herself.

In Claude Tag, each Slack channel's agent has a subject that Google Cloud rules can name. Mei copies it from the channel's **Advanced** tab in Claude's admin settings. If that tab doesn't show one, she can learn it from Cloud Audit Logs after a first token exchange.

Whatever its origin, a subject gets one check before it goes into an attribute condition, an IAM grant or a VPC Service Controls rule: it must start with her organization's **Subject prefix**, which has the form `wimse://identity.anthropic.com/org/<your organization ID>/agent/`.